# Decision guide: which fullscreen features does your terminal get in Claude Code?

Several visual features reached Claude Code's fullscreen mode in December 2026, each with its own conditions.

| Feature | Release | Terminals | Exception |
|---|---|---|---|
| Image thumbnails in the transcript | 2.1.353 (December 18, 2026) | Ghostty, kitty | Not on third-party providers |
| Tooltip with a link's address on hover | 2.1.353 | None named | Not on third-party providers |
| Hand pointer over buttons and links | 2.1.353 | Ghostty, kitty, foot | Not on third-party providers |
| Clickable choices in sandbox permission prompts | 2.1.354 (December 21, 2026) | None named | None stated |

**If you want to see images inline,** Ghostty and kitty both gained thumbnails in 2.1.353. Clicking a thumbnail enlarges it.

**If thumbnails get in your way,** turn them off:

```bash
export CLAUDE_CODE_IMAGE_THUMBNAILS=0
```

**If you use foot,** 2.1.353 gave you the hand pointer, but its thumbnail support named only Ghostty and kitty.

**If you connect through a third-party provider,** expect none of the three 2.1.353 features in the table.

**If you prefer the mouse,** fullscreen sandbox prompts accepted clicks from 2.1.354 on, alongside their keys.

**If animations stopped on Linux,** look at GNOME. Version 2.1.354 changed most animations to hold still when GNOME is set to reduce motion. Turning off "Reduce motion" in `/config` brings them back.